**Q: Unreal Engine Skills plugin: what concrete editor tasks can I do with it from Claude Code?**

The claude.com marketplace listing for Unreal Engine Skills names a range of jobs you can carry out in Unreal Editor from Claude Code. You can spawn actors, edit blueprints, author materials and build UI widgets. Animation and effects are covered too: scripting Sequencer animations, configuring Niagara VFX and setting up Control Rigs. For gameplay and testing, you can wire up Gameplay Ability System logic and run automation tests. The listing adds "and much more" after these. Claude Code performs the work through the Model Context Protocol (MCP), so you stay in your terminal.